**Q: I administer our Sandstone workspace. I've been telling colleagues that Claude can't add or remove workspace users, alter billing or mass-delete records through the connector. Is that accurate?**

That's accurate. Sandstone's listing on the Claude marketplace names three things that Claude cannot do through the Sandstone connector: change who has access to your workspace, touch billing, or delete records in bulk. The write abilities that the listing does describe are narrower. If a user allows it when connecting, Claude can create and update requests, tasks and comments for that user. On the reading side, Claude sees only what the user can already see in Sandstone.